At a newspaper, every AI request goes through a company gateway that tracks spending per desk. A developer building an article-formatting assistant has pointed the client at that gateway and is about to copy in a tool definition that streams long inputs as they are generated.

That definition contains `eager_input_streaming: true`, the Claude API tool field that turns off buffering of tool-input parameters so that fragments arrive as Claude produces them. A proxy or gateway in front of the API may reject this field. For code that points at a custom `base_url`, the rule is to leave the field off unless the upstream is confirmed to be the real API.

The developer therefore removes the field for now and asks what sits behind the gateway. Without it, the tool gets the default behavior: the API buffers and validates each parameter before emitting any `input_json_delta` events for it.